Authorized Anthropic personnel can read a record that Anthropic keeps of your Safety Cases, Safety Notices, and Safety Case Responses, wherever the Safety Cases themselves are delivered. Prompts and responses aren't part of that record. The three items it covers are readable by your team as well as by Anthropic, and the Enterprise Frontier Safeguards beta groups them under a single name, Safety Correspondence.